To pick a context strategy for a long-running Claude API agent, first locate the trouble. If context balloons within one session, the answer is compaction (summarizing the conversation in the current window) or tool-result clearing (removing old tool results while keeping the record that the calls happened). If instead a later session needs what an earlier one learned, neither of those carries it over. That job belongs to the memory tool, type `memory_20250818`, which persists notes in `/memories` between sessions.